The slow tail of a Claude API workload is the set of outlier tasks that take much longer than the typical one. It responds to different latency levers (changes that shorten the wait) than the typical wait does. When the complaint concerns these outliers, the first step is to find out why the slow tasks are slow, before any lever is chosen.